Tool calls whose names and inputs follow the definitions you wrote are what strict tool use provides in the Claude API, and you turn it on per tool with the optional `strict` property. Check the tool type before adding it. The two client toolsets, `browser_toolset_20260801` and `computer_toolset_20260801`, reject `strict: true` with an `invalid_request_error`, the wait tool (`wait_20261101`) returns a 400 error for it, and `mcp_toolset` doesn't offer it. Outside those four cases the property is available on all tools.